**What a meal plan prompt told Claude to include**

A meal plan from Claude can be required to state an accurate daily calorie amount and to break out protein, fat, and carb amounts. The prompt can also call for the timing of each meal, only foods that fit the restrictions, and every portion size in grams. A last requirement keeps the plan budget-friendly if budget is mentioned. These six items, in that order, were the numbered guidelines added to the meal planning prompt in the Claude Academy course Building with the Claude API.